# Code review: a search tool for the TypeScript Agent SDK

**Submitted code**

```typescript
import { tool } from "@anthropic-ai/claude-agent-sdk";
import { z } from "zod";

const searchTool = tool(
  "search",
  "Search the web",
  { query: z.string() },
  async ({ query }) => ({
    content: [{ type: "text", text: `Results for: ${query}` }],
  }),
  { annotations: { readOnlyHint: true, idempotentHint: true } }
);
```

**Argument order: approved.** `tool()` expects a name, a description, an input schema, a handler and optional extras, in that order. The result is an `SdkMcpToolDefinition<Schema>`, a type-safe MCP tool definition meant for an SDK MCP server.

**Schema and handler: approved.** `{ query: z.string() }` is the Zod shape (`AnyZodRawShape`) the function wants, and our Zod major version is not an obstacle since 3 and 4 both work. The handler is async and resolves to a `CallToolResult`. Its first parameter is typed `InferShape<Schema>`, and the second, `extra`, is unused here.

**Annotations: change requested.** `readOnlyHint: true` is right, as it tells clients that the tool does not modify its environment, and the default would be `false`. `idempotentHint` means that repeating a call with identical arguments adds no effect, but it matters only when `readOnlyHint` is `false`, so remove it. For a web search, the last argument should read:

```typescript
{ annotations: { readOnlyHint: true, openWorldHint: true } }
```

A `title` could be added as a human-readable name, since it is `undefined` otherwise.

**Other extras: optional.** Beside `annotations`, the extras object accepts two more fields. `searchHint` is a one-line capability phrase that appears in the deferred-tool list while tool search is active. `alwaysLoad: true` puts the tool's full schema in the initial prompt rather than deferring it.